**Cleaning up after test uploads**

*After a week of experiments I've uploaded the same PDF to the Claude Files API more times than I can count. Does the Anthropic Rust SDK let me see what's there and remove the extras, or is it limited to moving files up and down?*

It covers that too. Alongside `upload` and `download`, the `client.files()` accessor has three more methods:

- `list`, for listing files.
- `retrieve_metadata`, for getting a file's metadata.
- `delete`, for removing a file.

For your cleanup, `list` shows what has been stored and `delete` gets rid of the duplicates, while `retrieve_metadata` is there if you want to inspect a file first. All of these methods are reached through `client.files()`, and the Files API in the Rust SDK needs no beta header.